**I sent `custom_id`. What do I read on the way back?**

*My request arrays for the Claude Message Batches API use the snake_case key `custom_id`, in PHP. I assume the result objects mirror whatever I sent, so `$entry->custom_id`?*

That assumption doesn't hold. On the request side, the Claude PHP SDK accepts two spellings of the ID key, `customID` and `custom_id`, so your arrays are fine. On the result side, the property is `customID`, read as `$entry->customID`.

```php
$batch = $client->messages->batches->create(requests: [
    ['custom_id' => 'req-1', 'params' => $params],
]);

// after processingStatus === 'ended'
foreach ($client->messages->batches->resultsStream($batch->id) as $entry) {
    echo $entry->customID, "\n"; // req-1
}
```

Avoid a third spelling, `customId`, in requests. It goes out as written, and the request then has no `custom_id`.